# Worked Example: Reading Assembled Assist's Performance Figures

Anthropic's case study of Assembled reports several kinds of numbers for Assembled Assist, its Claude-powered AI agent and copilot for customer support. Each needs to be read with its scope.

**Step 1: A start and an end point.** For one major customer, accuracy went from 62% to 90% across hundreds of categories, a gain of 28 percentage points. The case study credits Assembled's evaluation approach with helping achieve this. All support agent responses go through an evaluation system, forming a golden dataset (a reference set for comparison), and the system studies the edits that agents make to AI-generated responses in order to improve accuracy continuously.

**Step 2: One customer over a stated period.** After 5 months with Assist, Honeylove's solves per hour increased by 54% and its escalations decreased by 20%. CSAT, a measure of customer satisfaction, rose by 18% for AI-powered responses. Starting values are not reported for these changes.

**Step 3: Headline results.** For Assist with Claude overall, the reported figures are a 20% increase in customer satisfaction alongside decreased support spend, an over 50% reduction in escalations, and more than 30% improvement in cases solved per hour. Assist also automated over 50% of cases while maintaining 90%+ customer satisfaction.

**Step 4: Setting them side by side.** Honeylove's 54% gain in solves per hour compares with a headline of more than 30%, while its 20% drop in escalations is smaller than the headline of over 50%. The number 90 also appears twice with different meanings: 90% is one customer's accuracy, and 90%+ is customer satisfaction.